After three acquisitions, an insurance-quoting company has services in eight languages, and its platform guild is drafting one shared helper spec: "fetch everyone in our Anthropic organization, however many there are." A contractor proposed hand-written request loops for each stack.

Those loops are unnecessary. Every Claude Platform SDK released from August 26, 2026 on includes the Admin API (organization management, under `client.beta.organization`) and can walk all pages of a list on its own. Only the spelling differs:

| SDK | Walks every page |
| --- | --- |
| Python | the returned iterator |
| TypeScript | `for await` |
| C# | `page.Paginate()` |
| Go | `ListAutoPaging` with `.Next()` / `.Current()` |
| Java | `.autoPager()` |
| PHP | `->pagingEachItem()` (0.55.0+) |
| Ruby | `.auto_paging_each` |
| Rust | `.auto_pager()` |

The spec can simply name the matching idiom per language, noting that PHP needs version 0.55.0 or later.